**Q: In anthropic-sdk-python, my defensive `isinstance` check is reported as unnecessary. Can I loosen the type hint or suppress the warning to keep it?**

Expect a review finding if you do. The repository's own rules in REVIEW.md report as Important an `isinstance`, `None` or `callable` check for a case the value's type already rules out, where the diff does either of these things to keep the check:

- widens the annotation
- adds a `reportUnnecessaryIsInstance` or `reportUnnecessaryComparison` suppression

Both of the workarounds you describe are named in that rule. The single exception is when a wrong value would be a security problem; in that case the check is not flagged.